**Q: What does the document from `/runbook` in Anthropic's Operations plugin look like? Which sections should I expect?**

The skill's output template is a Markdown document with eight sections in a fixed order, below a short header:

1. Purpose
2. Prerequisites
3. Procedure
4. Verification
5. Troubleshooting
6. Rollback
7. Escalation
8. History

The order follows a run of the task. The first two sections say why you are doing it and what you need, Procedure holds the steps, and Verification confirms success. Troubleshooting, Rollback and Escalation deal with problems, and History records past runs. The template is defined in `operations/skills/runbook/SKILL.md` in the anthropics/knowledge-work-plugins repository.